**Briefing for administrators: Claude Code 2.1.335**

Four items in release 2.1.335 of Claude Code, Anthropic's agentic coding tool, concern people who run it for an organization.

**Bitbucket and self-hosted runners.** Claude Code now treats ssh.bitbucket.org as Bitbucket Cloud. Sessions name bitbucket.org as their source, `--teleport` matches them, and OpenTelemetry repository attributes report bitbucket.org. On a self-hosted runner, `--git-ssh-rewrite ssh.bitbucket.org` now covers bitbucket.org sources too, so the key it uses needs access to those repositories. The order of updates matters: runners should be updated before users' CLIs update.

**Local MCP servers.** Where an organization is managed in Anthropic's Enterprise Admin Console and "Allow local MCP servers" is off, Claude Code stops local MCP servers. A server keeps running only if an admin's allowlist names it, so the allowlist is the place to record any local server that should stay available while the option is off.

**Windows command handling.** A new managed setting, `disableWindowsBashCommandSplit`, applies on the Pro and Max plans. Setting it to `true` keeps Bash commands in one argument, for tools that match command lines. The cost is that long commands may fail. The changelog marks the setting as v2.1.319 or later.

**Gateway sign-in.** Users who work over SSH, or on Linux with no display, now have a way to finish signing in to the organization's gateway through its identity provider. They reach it from `/login`.